Last quarter's runbook at a theater-subtitling service covers how the company connected its own storage in the Claude Console. An admin is now copying it for an opera house that will hold a bucket itself, and needs to know which lines to add.

For a customer's bucket with Enterprise Frontier Safeguards (EFS) on Claude Platform, the **Connect storage** dialog box needs two more things:

1. Select **Use this storage destination exclusively for one of your customers**, and select the opera house's user profile. The profile can't be added after the bucket is connected. If the checkbox is missing, cancel and register the bucket with the Admin API.
2. At the **Create in AWS** step (Amazon S3) or the **Create in Google Cloud** step (Google Cloud Storage), give the opera house what the step shows. The customer is the one who creates the bucket.